**What to prepare before using Pinecone in Claude Code**

Before launching Claude Code to work with the Pinecone vector database, a user needs a Pinecone API key in place; this is a requirement of the Pinecone plugin for Claude Code. Anyone without an account can create a free one at pinecone.io. The key is supplied as an environment variable, set ahead of starting Claude Code, under this name:

```
PINECONE_API_KEY
```